**Half our staff is hybrid. What should I warn them about before the Claude Enterprise IP allowlist goes live?**

Tell them that phones on mobile data, home Wi-Fi, and laptops off the VPN will be blocked until they connect through a network on the list.

Give your network team a separate warning. Claude in Chrome, Cowork, Remote Tools, and work across apps in the Office add-ins connect through `bridge.claudeusercontent.com`. Should your proxy route that host out through a different address than it uses for `claude.ai` and `api.anthropic.com`, that extra address has to be on the allowlist as well. The feature is in beta, so its behavior can change.